`injection_location` is a field on a Claude Managed Agents vault credential that controls where in a request the placeholder may be swapped for the real secret at egress, the point where the request leaves the sandbox. In the road trip planner quickstart, the sandbox variable `$NATIONAL_PARK_SERVICE_API_KEY` is an opaque placeholder. Egress swaps in the real key only when the host and the location are allowed. The sandbox sends requests to `developer.nps.gov` with this header:

```
curl -H "X-Api-Key: $NATIONAL_PARK_SERVICE_API_KEY"
```